SEP-2149 is the Specification Enhancement Proposal (SEP) that adopted the operating rules for working groups and interest groups in the Model Context Protocol (MCP) project. Those rules bind every group of both kinds. A group's charter cannot override them, so a charter clause that conflicts with the SEP-2149 rules has no power to replace them. Changing the rules themselves requires a Process SEP.